**`prompt_cache_warm` and `cache_ttl` in Claude Code PreModelSwitch input**

`prompt_cache_warm` and `cache_ttl` describe the prompt cache to a PreModelSwitch hook, which Claude Code v2.1.251 or later runs before applying a requested model switch. `prompt_cache_warm` is a boolean indicating whether the current model's prompt cache is likely still warm. When it is `true`, going through with the switch forfeits that cache. `cache_ttl` is a string giving the prompt cache lifetime of the main conversation at the moment of the switch, and it is either `"5m"` or `"1h"`.

```json
{
  "prompt_cache_warm": true,
  "cache_ttl": "5m"
}
```